Generic answers are what a scientist tends to get from an AI that lacks context about the work. The remedy is to learn what the AI needs to know and to make that information carry over from one session to the next. The outcome is an AI familiar with the scientist's research, methods and goals, along with five experiments to try. Claude Academy's AI Fluency for Scientists (beta) teaches this in "Give AI the context and goals it needs".